**No deprecation period is promised for dream requests and responses**

Code that builds dream requests or parses dream objects in the Claude API cannot count on a deprecation period before those shapes change. That period applies to stable endpoints, and the shapes used for dreams are volatile. A dream is the asynchronous job, started through the beta endpoint `POST /v1/dreams`, that reorganizes a memory store from past sessions. The name for this status of the Dreams API is research preview.